**Decision guide: which Claude Platform control fits the cost problem?**

*Is quality fine and cost too high?* Stay on the current model and try lower effort. Effort is the control that works inside one model: less intelligence in return for less latency and less spend, with no model switch.

*Are you selecting a model or replacing one?* Evaluate the candidates in the Claude model family on capability, speed, and cost together, and compare them on cost per completed task instead of per token. For high-volume work whose outputs you can check, try Claude Haiku 5.5 first.

*Does one Claude Managed Agents session need a spending ceiling?* Set a session budget, which places a hard dollar cap on that session. The amount is written in cents: "500" means $5. A workspace spend limit is a separate control that serves as the backstop for all the cost levers.

*Are you thinking of adding a second model?* Anthropic measured two multimodel shapes, the advisor pattern and the orchestrator pattern. These levers are narrower than prompt caching. In one coding benchmark on Claude Managed Agents, Claude Opus 5.5 at `medium` effort orchestrated Claude Haiku 5.5 subagents at `medium` with no added prompt. That setup cost $3.35 USD per attempt and passed 68.8% of attempts, against $4.78 USD and 72.1% for Claude Opus 5.5 alone at `medium`. Anthropic's webinar "Building on the Claude Platform" gives a walkthrough of both patterns.